`speed: "fast"` turns on fast mode in Messages API requests. When moving such requests from Claude Opus 5.5 to Claude Fable 5.2, keep the setting only on a platform or hosting option where fast mode availability is listed for the model you move to, and re-baseline cost against fast mode prices there. Remove it on all other platforms and hosting options, and in Claude Managed Agents. Claude in Microsoft Foundry is an exception: drop `speed: "fast"` and send requests to a `claude-fable-5-2-fast` deployment.